Matching an agent's reported hostname to a real Docker container takes one command on the self-hosted Claude Managed Agents Compose stack. Keep the chat with the agent open, and switch to the terminal that you use for `docker compose`. There, filter the running containers by the label that sandbox containers carry, `cma-server.sandbox`:

```bash
docker ps --filter label=cma-server.sandbox
```

Should the list come back blank, have the agent run `hostname` again and repeat the command during its reply.